Some networks block or simply have no route to `downloads.claude.ai`. An administrator who needs Claude Desktop on third-party (3P) on such a network should deploy the offline installer in place of the standard one. Machines that already run the standard package can be switched too, since swapping the standard package for the offline package is supported on Windows and on Linux.